**Was there ever a ZDR option for Claude's top-tier models?**

*A colleague recalls an announcement last November but not the name. Who could use it, and where?*

That was Enterprise Frontier Safeguards (EFS), which launched in beta on November 23, 2026. EFS is Zero Data Retention (ZDR) for eligible organizations that use Claude's most capable models, meaning that Anthropic doesn't retain the prompts and responses. It launched on three platforms:

- Claude Platform
- Claude Platform on AWS
- Claude Models on Google Cloud (Anthropic managed)

Eligibility was a condition, and the EFS setup guide explains how to get access. One exception matters: a workspace on Anthropic-managed storage wasn't on EFS, since Anthropic stores that workspace's encrypted copies (Sealed Safety Data).